**Q: I'm building a Windows app on the Zoom Meeting SDK and want my own meeting interface. Is there just one way to do that?**

There are two fundamentally different ways, according to the Zoom Meeting SDK (Windows) skill in the partner-built Zoom plugin of the anthropics/knowledge-work-plugins repository. In the SDK-rendered approach, built on `ICustomizedVideoContainer`, the SDK draws the video into your window and you control the layout. In the self-rendered approach, built on `IZoomSDKRenderer` with raw data, you receive raw frames for each participant and draw them yourself. Both need Custom UI mode, which you turn on with `ENABLE_CUSTOMIZED_UI_FLAG`. What separates them is who renders the video: the SDK or your code.